A systems architect is planning software helpers for several departments and asks how another company stopped one department's helper from reaching into another's work. etoro, the trading and investing platform, put more than 20 of its own agents, built on Claude Code, to work across architecture, IT operations, DevOps, banking, finance, and marketing. Each agent has three things of its own: an identity, a memory, and a sealed environment. CEO Yoni Assia described the effect with an example: "The neo-banking agent and the marketing agent can't touch each other's world, by architecture, not by promise." Anthropic's case study says this separation is what lets a regulated company such as etoro trust its agents.